After linking borrowing costs to the debt tab, a private equity associate gets an Excel warning that a formula depends on its own result. He wonders whether he broke the model.

The loop comes from interest expense. The 3-statement-model skill, in the model-builder plugin of Anthropic's financial-services repository, traces this circular reference as Interest → Net Income → Cash → Debt Balance → Interest, and notes that circular reference warnings may be intentional for interest calculations.

The skill handles the loop in three steps:

1. Turn on iterative calculation in Excel through File → Options → Formulas → Enable iterative calculation.
2. Set maximum iterations to 100 and maximum change to 0.001.
3. Add a circuit breaker toggle in the Assumptions tab.